A market-research product has Claude write in-depth industry briefs. Looking through logs, the developer finds unfinished briefs with different causes: some ran into the output cap, some ran out of time on the server, and some came back marked as a paused turn. She wonders whether each needs its own recovery path.

Resumable Messages, in beta on the Claude API with the `resumption-2026-10-08` header, covers all three. The API can pause the turn and return a resumption token when a response stops:

- at `max_tokens`
- at the server timeout
- with `pause_turn`

The token is what lets a later request pick up the same turn. Her client sends the complete blocks back with it, and Claude continues from where it stopped. A token isn't guaranteed: the feature is intended for long responses, and a short one might not receive a token.